`thinking: {"type": "between_tools"}` is the setting that has Claude Sonnet 5.5 respond without thinking first; `"disabled"` is not the value to send for this model. It can be combined with `low`, `medium` or `high` effort, where effort is the token-spending level. At `xhigh` or `max` the request returns a 400 error, and adaptive thinking, the default, has to be used. A valid Messages API call in Python:

```python
import anthropic

client = anthropic.Anthropic()

response = client.messages.create(
    model="claude-sonnet-5-5",
    max_tokens=4096,
    thinking={"type": "between_tools"},
    output_config={"effort": "medium"},
    messages=[{"role": "user", "content": "Suggest a name for a weather app"}],
)
```